A payroll analyst opens Claude for Excel from her home office, asks a question about a workbook, and sees "Connection refused." Her company runs the Claude for M365 add-ins through an LLM gateway, a service that routes requests to the organization's chosen model provider, instead of through individual Claude accounts.

On third-party platform connections, "Connection refused" or a network error means the gateway URL or cloud endpoint is unreachable from the user's network. She and her IT team work through four checks:

1. The URL is correct.
2. The service behind it is running.
3. No firewall or VPN restriction blocks the connection.
4. Every required domain on the add-in's network allowlist is allowed.

The same checks apply when the add-in calls Amazon Bedrock, Google Cloud Vertex AI or Microsoft Foundry directly.